**Q: Headers for the memory store archive endpoint?**

The Claude API's beta Archive a Memory Store endpoint, `POST /v1/memory_stores/{memory_store_id}/archive`, lists three headers and marks each one optional:

- `anthropic-version`, a string
- `anthropic-beta`, an array of AnthropicBeta values
- `anthropic-workspace-id`, a string

Anthropic's example requests still send the first two, as `anthropic-version: 2026-10-21` and `anthropic-beta: agent-memory-2026-07-22`. The example for Claude Platform on AWS sends `anthropic-workspace-id` as well. Authentication comes on top of these; the example against `api.anthropic.com` uses `Authorization: Bearer $ANTHROPIC_API_KEY`. Remember that an archived memory store can't be unarchived.